**After a refused turn on the Claude API**

When a turn is refused on a request that enables the Resumable Messages beta (`resumption-2026-10-08`), a second model can take over that same turn; this handover is called fallback. A separate rule covers an application that has no usable resumption token and adds a new `user` message after the refusal. It does not run the turn's tool calls, and it starts the message with a `tool_result` error result for each `tool_use` block, apart from skipped calls.